**`group_by[]` dimensions**

`group_by[]` chooses how `GET /v1/organizations/analytics/usage`, a beta Claude API endpoint, breaks out token usage. It accepts at most 5 dimensions from this list: `actor`, `actor_type`, `agent_id`, `api_key_id`, `claude_project_id`, `claude_tag_category`, `claude_tag_user_id`, `context_window`, `deployment_id`, `environment_id`, `inference_geo`, `model`, `organization_id`, `product`, `rbac_group_id`, `service_tier`, `session_id`, `slack_channel_id`, `speed`, `user_profile_id` and `workspace_id`.

```
GET /v1/organizations/analytics/usage?starting_at=2026-03-01T00:00:00Z&group_by[]=product&group_by[]=model
```